The Claude Enterprise plan from Anthropic includes Enterprise security and compliance, chat, Claude Code, Cowork and connectors. It also includes single sign-on (SSO), directory sync (SCIM) and audit logs. Anthropic's enterprise solutions page ends this list with "and more", so the named items are not the plan's complete set of features.